`file.write_to_file("eligibility_list.csv")` saves the zero data retention (ZDR) eligibility list after Anthropic's Python SDK downloads a version by its `id` on the Claude API (beta `platform-efs-attestation-2026-11-05`):

```python
client = anthropic.Anthropic()

file = client.beta.user_profiles.eligibility_lists.download(
    "elst_011CZkZEw1jJdr7oATSiWoB2"
)

file.write_to_file("eligibility_list.csv")
```

Use the saved file only once its size equals the version's `size_bytes` and its SHA-256 hash equals `sha256`. A difference in either means downloading the whole file again. An organization gets up to five downloads a minute; past that, a 429 error means waiting 60 seconds.